# Files in and out of a session in the assistant-ui quickstart

The assistant-ui × Claude Managed Agents quickstart (anthropics/claude-quickstarts, `managed-agents/assistant-ui`) moves files in two directions: attachments go into the agent's container, and deliverables come back to the browser.

**Inbound.** An upload is attached to a session with `sessions.resources.add`. Its `mount_path` parameter is the absolute path inside the container, and the default is `/mnt/session/uploads/<file_id>`. The quickstart's composer, the box where the user writes messages and drops files, goes one level deeper and mounts at `/mnt/session/uploads/<file_id>/<name>`. Each part has a job. The file id stops repeat uploads of the same filename from colliding, and the basename keeps the path readable.

The message that accompanies the upload tells the agent that exact path. The quickstart treats this as a strict rule: the path that was mounted and the path that was announced must always be the same string.

**Outbound.** Files the agent produces as deliverables belong in `/mnt/session/outputs/`, which is how they show up as download chips in the chat.

Those chips depend on `files.list({ scope_id })`, the call that lists the files a session has produced. It is newer than the rest of the API and may not be enabled on every organization. When the call fails, `lib/managed-agents/session-files.ts` catches the failure and still returns the mounted uploads, so uploads remain visible while outputs do not appear. Downloads of anything outside the session's file set stay refused in that case too. If the agent writes a file and no download chip ever appears, the availability of this call is the first thing to check.